**Q: Our gateway rewrites headers and forwards model calls from self-hosted Claude Managed Agents onward. I believed that dropping `User-Agent` left no trace of the software. True?**

That belief overlooks the request body. Besides the `User-Agent` header, model calls can carry the label `cma-server` as `metadata.user_id`. The server sends that field to the Claude API, Microsoft Foundry, and gateways that accept the same requests as the Claude API. Where such a call reaches Anthropic, Anthropic can count usage of self-hosted Managed Agents from the label even if a proxy removed the header.

Forwarding matters too. When a model gateway or proxy passes a call on to another provider, `metadata.user_id` can go with it. The label is identical on every server and doesn't itself identify your deployment, users, or sessions.